**`crossSessionInbound` in a Claude Code worker's `--settings` value**

`crossSessionInbound` chooses what a Claude Code session does with messages from your other sessions. Set to `accept` in the `--settings` value of a `claude -p` worker, it lets that non-interactive worker take messages unattended:

```json
{
  "crossSessionInbound": "accept"
}
```

Passed this way, the value wins even when the project's `.claude/settings.json` sets `hold` or `refuse`. It doesn't beat everything, though: a `hold` or `refuse` in managed settings or in `.claude/settings.local.json` continues to apply.